Gareth wants Claude Code to search a sibling repository that sits outside the folder he started the session in. The search is refused:

```text
ripgrep was found only by name on PATH, and a search outside the working directory cannot apply your Read deny rules in that configuration
```

Ripgrep, whose binary is called `rg`, is the search program involved. Claude Code couldn't resolve `rg` to an absolute path, and in that configuration a search beyond the working directory wouldn't be covered by his `Read` deny rules, the permission rules that block reading certain paths. It declines such searches rather than run one the rules don't cover.

Gareth has two options. He can install ripgrep with his package manager so that `rg` resolves to an absolute path on `PATH`, or he can keep his searches under the working directory. Versions before v2.1.251 don't show this refusal.